**Q: I've got an authorization check, an input validator and an audit logger. Do I have to merge them into one function for the Claude Agent SDK?**

No. List several matcher entries under one event, here `PreToolUse`, which fires before a tool call. In Python:

```python
options = ClaudeAgentOptions(
    hooks={
        "PreToolUse": [
            HookMatcher(hooks=[authorization_check]),
            HookMatcher(hooks=[input_validator]),
            HookMatcher(hooks=[audit_logger]),
        ]
    }
)
```

In TypeScript:

```typescript
const options = {
  hooks: {
    PreToolUse: [
      { hooks: [authorizationCheck] },
      { hooks: [inputValidator] },
      { hooks: [auditLogger] }
    ]
  }
};
```

The names stand for callbacks that you define. These entries omit the matcher pattern, so nothing filters them by tool name. They run in parallel and can finish in any order, so keep them independent. For permission decisions, the most restrictive result applies.